**We set `--trust-workspace false` on our Claude Code self-hosted runners, and sessions lost the extra directories and allow rules they relied on. Where do those go now?**

Move them to the `settings.json` in the host config directory, the directory that the runner snapshots at startup and seeds each session from. With `--trust-workspace` set to `false`, the runner ignores a repository's `permissions.allow` and `additionalDirectories`, along with its hooks (v2.1.319 or later) and its `model` and access-granting `sandbox.*` keys (v2.1.339 or later). Any setting that sessions still need belongs in the host file instead.

Write the entries in `additionalDirectories` as absolute paths. Self-hosted environments, in which the runner executes Claude Code cloud sessions on your hosts, are in public beta on Team and Enterprise plans.